**idealista in the Claude marketplace**

idealista is a property search service, and it has a listing in the Claude marketplace at claude.com/marketplace/plugins/idealista. The listing carries the tagline "Find properties to buy or rent" and has an "Add to Claude" link. Once idealista is connected, a person looking for a home or another kind of property can search for it from within a conversation with Claude.

*Coverage.* According to idealista's listing, the connection gives access to the largest selection of property listings in Spain, Italy, Portugal and France, with France marked "(beta)". The description of the selection as the largest is the listing's own claim. It also says that the property information includes photos, property descriptions and idealista maps, and that these come combined with Claude's conversational capabilities.

*Tools.* Four tools make up the idealista integration for Claude. The listing names them as follows:

- `get_howto`
- `guide_idealista_assistant`
- `property_detail`
- `search_properties`

Together, these points describe the integration: its purpose is finding property to buy or rent, its stated reach is four countries with France in beta, and it provides Claude with four named tools.